Zeta Labs found that Claude Opus 5.5 used fewer turns and fewer tool calls per task than Claude Opus 5. According to Anthropic's account, this came at nearly half the cost, and Zeta Labs had twice as many of its hardest tasks completed. Anthropic used the result to show that Opus 5.5 can need fewer turns for the same task, while cautioning that this won't hold for every task.